Someone who already has technical specifications, research data or lengthy documentation for a device or drug can hand it over at the very start, during Step 0, when the intervention is initialized. The later protocol steps refer back to that material so the protocol is better informed. It is kept in `intervention_metadata.json`, under a field named `initial_context`. This is how the clinical-trial-protocol-skill in Anthropic's Life Sciences Marketplace for Claude Code carries user-supplied background through its workflow.